An operations analyst built a warehouse agent on the Claude API and sees three symptoms. Every request begins with the whole procedures handbook pasted in, each step of a long job carries more history than the step before, and the replies run longer than anyone reads.

The checklist in the Claude Cookbook guide "Cost Optimization on the Claude API" has a separate lever for each symptom. Input token management means letting the model discover context via tools, which addresses the pasted handbook. Agent-loop efficiency means keeping multi-turn context from compounding, which addresses the swelling history. Output token management means handing the model tighter generation constraints, which addresses the long replies. These are steps 3, 4 and 5 of the checklist. They follow the baseline eval and prompt caching, they precede the Batch API and model selection, and she should apply them one at a time.